**Three Anthropic GitHub repositories for skills and plugins, compared**

The skills README of anthropics/claude-code-playground distinguishes its own directory from two other GitHub repositories. Each of the three holds something different.

*anthropics/skills.* According to that README, this repository is where the official example skills live. It is also the home of the Agent Skills spec.

*anthropics/claude-plugins-official.* The same README names this repository as the location of installable plugins.

*The `skills/` directory of anthropics/claude-code-playground.* This directory contains reusable skills that the Anthropic DevRel team uses in its own work and that sit outside the official plugin marketplace. The playground, a collection of Claude Code setups, skills and demos, is not an official Anthropic product. Its entries come as-is: there is no support, and nothing guarantees that they still work.

The three differ first in content: examples and a specification in anthropics/skills, plugins that can be installed in anthropics/claude-plugins-official, and the DevRel team's own skills in the playground. A second difference is standing. The README calls the example skills in anthropics/skills official, while the playground explicitly disclaims being an official product.

A possible path links the repositories. The playground's skills are shared as-is for now, and the README says they "may move to one of those repositories later", meaning anthropics/skills or anthropics/claude-plugins-official.